A contractor is writing a report that prints "before" and "after" for each preference that employees change in Claude. His code casts every value to true or false, so a renamed user shows up as "True".

In the Claude Compliance API feed, `GET /v1/compliance/activities`, a `claude_user_settings_updated` activity lists its changes in a required `updates` array. Each entry has a `type` naming the setting, plus optional, nullable `previous_value` and `current_value`. The value type depends on the setting: strings for `full_name` and `display_name`, booleans for toggles such as `artifacts_enabled`, `latex_enabled`, `analysis_tool_enabled` and `chat_suggestions_enabled`.

```python
for update in activity["updates"]:
    print(update.get("type"), update.get("previous_value"), update.get("current_value"))
```

Changes to `full_name`, `display_name`, `latex_enabled` and `chat_suggestions_enabled` aren't among those currently recorded, but older events may list such settings.